Measurement should come before any increase in thinking depth on Claude Fable 5.2. If tests on your toughest long-running coding or agentic workload show a real improvement from more effort, `xhigh` is the level to adopt. If the goal is to learn the model's ceiling, or the task is a rare one where time and token use are of no concern, `max` fits. Everything else starts at the level that already delivers most of the capability gain, the API default `high`.